**What to clean up before updating a self-hosted runner**

An organization could see self-hosted runner sessions charged to its own cloud bill after moving to Claude Code 2.1.340 (December 8, 2026). The change was marked as breaking: sessions started following the cloud provider and sign-in command set in one file. Unwanted entries of those two kinds need to be removed ahead of the update, not after it. The file to check is `managed-settings.json`.